Claude Fable was used by a Jane Street researcher to refactor a large Python application that he had built, organizing its sprawling code into a clean structure. He then migrated the codebase to a more robust language in about one week. According to Anthropic's case study on the trading firm, similar work would normally have taken a team months to complete.